**Q: I committed `"syncClaudeAiSkills": false` to our repo's `.claude/settings.json` so nobody's claude.ai skills would download in Claude Code. It does nothing. Isn't every key valid in the project file?**

Not this one. `syncClaudeAiSkills` controls whether terminal sessions signed in with a claude.ai account download that account's skills, and the project-level `.claude/settings.json` is outside its scope. It takes effect in these places:

* user settings, `~/.claude/settings.json`
* local settings, `.claude/settings.local.json`
* managed settings, which your organization deploys
* files passed with `--settings`

Move the entry to one of them:

```json
{
  "syncClaudeAiSkills": false
}
```

Once it applies, Claude Code stops the download and can move already-downloaded synced skills to a `.trash/` folder.